**Agent Proxy setup: the host check and cleanup**

The setup checks for Claude Code's self-hosted Agent Proxy (public beta) include the hosts that your sessions call. Each one must answer the proxy's Linux VM with an HTTP status and no TLS error. For a host whose certificate comes from a private certificate authority (CA), trust that CA on the VM. Two tasks follow the checks. If you use an outbound allowlist, close any egress that you opened only for setup. Also note when the Agent Proxy key and the certificates expire.